A startup founder comparing language models wants to hear from a team that has measured one against the others in a real product. Hostinger offers that view. Dainius Kavoliunas, Head of Product for Hostinger Horizons, the company's AI website and app builder, said: "Quality-wise, versus other models, we were blown away by the detail and scope of what Claude makes possible from a single API call." An API call is one request to the model. According to Anthropic's case study, the Hostinger team also found that Claude's ability to understand complex, multi-step instructions let them deliver results with near zero technical overhead for users. The founder should read these as Hostinger's own assessments of Claude in Horizons, reported in a customer story.